**Can a Claude Tag Terraform key carry only the write scope?**

*An experienced admin asks:* Our deploy job exists purely to push Claude Tag changes to Slack. Can I grant just `write:claude_tag` and leave out read access?

*Answer:* No. For Claude Tag, Anthropic's Terraform provider needs an Enterprise Admin API key with `read:claude_tag` as the baseline. The `write:claude_tag` scope comes on top of it and is required to apply changes. A job that applies changes to Slack channel or workspace settings therefore needs a key holding both scopes.

Supply that key through the `ANTHROPIC_API_KEY` environment variable, which is where the provider reads it. The Claude Tag API behind these resources is in beta and available only to Claude Enterprise organizations.